Tokens created with `setup-token` for continuous integration (CI) are among the Claude Code sign-ins that end when you log out of all active Claude sessions. That account-wide logout, performed in Settings > Account on the web version of Claude, signs you out of Claude Code along with browsers, mobile devices and desktop applications. CI tokens get no exemption from it, whereas API keys are left unaffected.